A junior engineer at an architecture firm, Daniel, inherits a cleanup script that ends leftover agent jobs on the firm's own servers. The script posts nothing but a pair of braces, and he worries that it cuts jobs off abruptly.

It does not. The script calls the Claude API's beta Stop Work endpoint, `POST /v1/environments/{environment_id}/work/{work_id}/stop`, which stops a work item, the unit of work in a self-hosted environment. The endpoint's one body parameter is `force`, an optional boolean that defaults to `false`. A curl call ending in `-d '{}'` sends an empty JSON object, so `force` keeps that default and the work item gets a graceful shutdown.

An immediate stop happens only when the body sets the flag, as in `-d '{"force": true}'`. Daniel can leave the script unchanged if graceful shutdown is what he wants.